# Worked Example: OAuth Discovery for a Claude Connector on a Serverless Platform

A team hosts a remote MCP server for Claude at `https://app.example.com/api/mcp`. Their serverless platform routes only requests under `/api/`, so nothing can be served from `/.well-known/*` at the root. Sign-in is handled by `https://auth.example.com`.

**Separate hosts are acceptable.** Claude finds the authorization server by reading the protected resource metadata (RFC 9728), a JSON document that names it, and the named server doesn't have to share a host with the MCP server. The team writes:

```json
{
  "resource": "https://app.example.com/api/mcp",
  "authorization_servers": ["https://auth.example.com"]
}
```

**The document can live elsewhere.** The URL that points to it may be any HTTPS location that serves the JSON, on or off the MCP server's origin. On a platform with this routing limit, an explicit pointer is the most reliable path. The team publishes the file on a static host and returns this to unauthenticated requests:

```http
HTTP/1.1 401 Unauthorized
WWW-Authenticate: Bearer resource_metadata="https://static.example.com/oauth-protected-resource"
```

**The status must be `401`.** An early build wrapped errors in a `200` response that carried the same header, and sign-in never began. Claude ignores `WWW-Authenticate` on a `200`.

**Scopes can be set on the same response.** The team wants to choose exactly which scopes Claude asks for, so they add a `scope` parameter to the `WWW-Authenticate` header of the `401`. Had they omitted it, Claude would request whichever scopes the protected resource metadata advertises in `scopes_supported`.